**Baseline scored 71% on all 200 cases. My new prompt got 64% on the trimmed set of 40. Did I make the Claude app worse?**

Those two numbers can't tell you. The trimmed set and the full set are different populations: the 40 were chosen for being discriminating, with always-pass and always-fail cases filtered out. Never put scores from the two sets in the same comparison.

The workable schedule is to run the top K cases (your 40) in every iteration round and compare those scores only with other scores on the same 40. The full 200 run twice: once on the baseline, and once on the winning variant at the end to confirm. Compare those two full-set scores with each other.